**Q: My research agent on the Claude API closes every run with a chatty wrap-up, and I dig the result out of it with regex. Is there a cleaner ending that's also quicker?**

Give the agent a tool whose job is to submit the final answer, and make that tool's schema the output you want. If you need a verdict and a list of supporting record IDs, those become the tool's fields, and the model finishes the task by calling it.

For an agent, this is the tightest output shape available. It helps latency because Claude writes output tokens one at a time, so any wrap-up prose left unwritten comes off the time to finish. A tight schema can also leave out content the task needs, so run your eval on the change.